`proxyAuthenticator()` is the method on the Anthropic Java SDK's client builder for a proxy that asks for a password. It supplements `proxy()` and doesn't replace it, so both are called on `AnthropicOkHttpClient.builder()`. The proxy itself can be declared with `Proxy.Type.HTTP`, a type that carries HTTPS requests too.

```java
AnthropicClient client = AnthropicOkHttpClient.builder()
    .fromEnv()
    .proxy(new Proxy(Proxy.Type.HTTP, new InetSocketAddress("proxy.example.com", 8080)))
    // For a proxy that needs a password, also call proxyAuthenticator() here
    .build();
```